Monday morning at a freight rail scheduler's office starts with an expired certificate on the Kubernetes install that gives Claude access to timetables. The on-call engineer doesn't want to wait for the next daily run.

On Helm, a Claude Enterprise MCP tunnel has a renewal CronJob, and a one-off Job created from it renews a server certificate that the setup component issues. If the last setup run failed, the engineer runs setup again first. Then come four commands:

```bash
kubectl -n mcp-tunnel create job renew-now --from=cronjob/mcp-tunnel-cert-renew
kubectl -n mcp-tunnel wait --for=condition=complete job/renew-now --timeout=120s
kubectl -n mcp-tunnel logs job/renew-now
kubectl -n mcp-tunnel delete job renew-now
```

They create the Job, wait for it to complete, show its log, and remove it. An install with another name uses that name in place of `mcp-tunnel`. Teams that issue their own certificate skip these commands. Research preview tunnels need release 3.0.0 or later.